How long can a new Claude Enterprise group's name be? At least 1 character and at most 255. A group created through the Admin API with that name has no roles attached, shown as `role_ids: []`, and no members until you add some. It is labeled `source_type: "direct"`, so the API can later rename it, delete it or change its membership. The creating request is `POST /v1/organizations/rbac_groups`, sent with a `write:rbac_groups` key, which the Anthropic Python SDK exposes as follows:

```python
client = anthropic.Anthropic()

group = client.beta.organization.rbac_groups.create(name="Design")
print(group.id)
```